# Planning Memo: Ranking Active Claude Models by Remaining Runway

To: platform team
Re: choosing Claude API model IDs for services that ship next year

Every model below is Active, Anthropic's term for fully supported and recommended. Each carries a tentative retirement date phrased as "not sooner than," so the date marks the earliest point of retirement. Sorting across families shows which choices postpone the next migration longest on Anthropic-operated platforms.

| Not sooner than | Models |
| --- | --- |
| December 21, 2027 | `claude-opus-5-6`, `claude-sonnet-5-6` |
| November 9, 2027 | `claude-fable-5-2`, `claude-mythos-5-2` |
| October 7, 2027 | `claude-haiku-5-5` |
| September 28, 2027 | `claude-sonnet-5-5` |
| September 22, 2027 | `claude-opus-5-5` |
| September 1, 2027 | `claude-fable-5-1`, `claude-mythos-5-1` |
| July 24, 2027 | `claude-opus-5` |
| June 30, 2027 | `claude-sonnet-5` |
| June 9, 2027 | `claude-fable-5`, `claude-mythos-5` |
| May 28, 2027 | `claude-opus-4-8` |
| April 16, 2027 | `claude-opus-4-7` |
| February 17, 2027 | `claude-sonnet-4-6` |
| February 5, 2027 | `claude-opus-4-6` |
| October 15, 2026 | `claude-haiku-4-5-20251001` |

Three observations follow. Fable and Mythos models of the same version share a date, so `claude-fable-5-1` and `claude-mythos-5-1` have equal runway. Opus and Sonnet share a date only at version 5.6; `claude-sonnet-5-5` is listed six days later than `claude-opus-5-5`. Haiku has just two active entries, and `claude-haiku-4-5-20251001` holds the earliest date of any active model.

Suppose a service must run unchanged through August 2027. The first six rows have earliest dates after that month, while `claude-opus-5` (July 24, 2027) and everything beneath it could retire before the service's planned end. This ranking addresses lifecycle only; each candidate still needs testing on our own tasks.